A certificate authority (CA) that can't issue a server certificate for its full 90 days gets its own handling in MCP tunnel setup on Claude Enterprise. You use the procedure for replacing your own CA, and you don't revoke the CA at this stage if it's in use. For every other reason to bring a new CA, the tunnel needs that CA added before setup receives it. During a first install, go through **Your own CA** again with the new CA, in the certificate setup for Helm or for Docker Compose. These cases follow the setup error `the CA that you supply is not usable`.